Elevator technicians ask questions about equipment manuals that run to hundreds of pages. The developer of their field-support app wrote a splitter that cuts each manual into small pieces, queries them one by one, and stitches the answers together. Cross-references between chapters get lost along the way.

Both `claude-fable-5-2` (Claude Fable 5.2) and `claude-mythos-5-2` (Claude Mythos 5.2) have a 1M token context window by default. A manual that fits within 1M tokens, together with the technician's question, can go into a single Messages API request, and the splitter is needed only for material beyond that size.

Output has its own, smaller ceiling: up to 128k output tokens for each request on either model. If the app asks for a rewritten service guide longer than that, the developer has to produce it across several requests.